**Glossary for developers calling Claude Opus 5.6 through the Claude API**

**Effort.** The main control over how much Claude Opus 5.6 thinks. The request parameter is `output_config.effort`, and its default value is `medium`. The Java and PHP SDKs spell it `outputConfig.effort`, and the C# and Go SDKs spell it `OutputConfig.Effort`.

**`max_tokens`.** The token limit on a response, named `maxTokens` in Java and PHP and `MaxTokens` in C# and Go. Thinking by Claude Opus 5.6 counts toward it even when the thinking is never returned to the caller. For agentic coding the recommended value is 128,000, and a lower limit can cut off a long turn.

**Progress-update `thinking` block.** A content block that carries an update from Claude Opus 5.6 when the update runs longer than a sentence or two. It is empty by default. When a request sets the thinking `display` value to `"updates"` under the `thinking-display-updates-2026-08-18` beta, each of these blocks holds a summary of its update. The model's reasoning stays hidden under that setting.

**Prefix check.** A check that a request can fail when the system prompt has been edited partway through a conversation, in which case the API returns a 400 error. A changed system prompt therefore goes into new conversations only. A conversation with Claude Opus 5.6 that is already under way receives new instructions as a new message.

**1-hour cache.** The prompt cache option recommended for a Claude Opus 5.6 agent whose cache expires while long commands or tests are running.